Claude Enterprise data is the only data served by the content endpoints of Anthropic's Compliance API. Those endpoints cover chats, files, projects, project attachments, local session transcripts (sessions on users' machines), and remote session transcripts (sessions in the cloud). The Activity Feed has a wider reach and a different subject: it surfaces administrative and resource events organization-wide.